**Worked example: a routine ticket access request at StubHub**

This illustration follows an imagined customer through the Claude-based support setup that Anthropic's StubHub case study describes. The customer is hypothetical; the components come from the case study, which does not state the Claude model version in use.

**The request.** A fan with a concert that evening messages StubHub's chatbot and asks for help accessing a ticket. Accessing tickets before events is one of three chatbot tasks named by Timothy Addison, Engineering Org Chief of Staff at StubHub, along with tracking orders and getting event updates.

**The earlier experience.** Addison said that tasks of this kind previously took 20 minutes and required multiple calls.

**Gathering context.** Claude is connected to StubHub's internal systems through a RAG (Retrieval-Augmented Generation) pipeline, which retrieves relevant information for the model to draw on when it replies. For a request like this one, the pipeline can pull:

- real-time knowledge base data,
- customer details,
- order context.

**Resolving the case.** If the request is routine, it falls within what Addison described when he said that Claude "handles the full customer journey for routine cases, from inquiry to resolution." The fan's question is then opened and closed by the assistant.

**The wider team.** Human agents remain part of the operation. Claude works alongside them, and the case study characterizes the support as policy-compliant and delivered at scale. Addison added that customer service was becoming a core part of StubHub's product experience, and that the change "goes beyond automation to streamline our entire support ecosystem."